**Checking spend limits and credentials on unattended jobs**

Viktor, finance lead at a small agency, asks what stops an unattended nightly agent from overspending and where it gets its logins. The developer has been answering from a hand-kept spreadsheet.

The job is a Claude Managed Agents deployment (beta), and the deployment object returned by `POST /v1/deployments` holds both answers. The optional `budget` field is a spend ceiling stamped onto each session created from the deployment, so it applies per session. It is absent when no budget is set. The amount is a string in cents: "500" is $5, not $500, and "2500" is $25.00. `USD` is the only currency currently supported.

The `vault_ids` field is an array of strings listing the vaults that supply stored credentials to those sessions. A deployment can be created with at most 50 vault IDs.